Service logs in an Enterprise Admin Console deployment of Claude Desktop cover the console, Claude sign-in, and the requests that users' apps send to Anthropic. Anthropic stores them. An entry can include details such as organization and account IDs, IP address, user agent, the time, and the API route called with its result. Anthropic also keeps analytics of the console and Claude sign-in, such as pages viewed and actions taken. The telemetry switches on the **Telemetry & updates** page don't affect these logs or analytics.